**Q: Do I get to see my business profile before the Small Business plugin saves it? I'm assuming so.**

You assume correctly. The pass criteria for smb-onboard, the onboarding skill in Anthropic's Small Business plugin, require Claude to show the owner a draft of the business profile before writing it. In the example transcript, Claude presents the draft, asks "Look right?" and saves after the made-up owner confirms.

The example profile has nine fields:

```
Business: Hardware store — retail and light contractor supply
Size: 4 people (including owner)
Top headaches: cash flow gaps · slow-paying contractors · scheduling part-timers
Connected tools: Xero, Gmail
Country: AU
Currency: AUD
Financial year end: 30 June
Weekly cadence: weekly check-in every Monday
Onboarded: 2026-04-23
```